**After I create a workspace via the API, what comes back? I mainly need the new ID.**

A successful call to the Claude API's beta Create Workspace endpoint (`POST /v1/organizations/workspaces`) returns HTTP 200 and a Workspace object whose `type` is always `"workspace"`. Your ID is in `id` and looks like `wrkspc_01AbCdEfGhJkLmNpQrStUvWx`.

The object also carries `name`, `display_color`, `tags` and the `data_residency` configuration. The `created_at` and `archived_at` fields are RFC 3339 datetimes, and `archived_at` is `null` when the Workspace isn't archived. The `compartment_id` identifies the Workspace's encryption compartment. Both `external_key_id` (the customer-managed encryption key configuration) and `user_profile_id` can be `null`. An `inference_data_privacy` object appears only if you send `efs-2026-10-01` in the `anthropic-beta` header.